A restaurant owner, Giulia, revises her staff handbook in Google Docs every few weeks. She worries that Claude will answer scheduling questions from an outdated copy, so she has been removing and re-adding the handbook after each edit. That routine is unnecessary when the document comes in through Claude's Google Drive connector. Google Docs added to chats and projects sync directly from Google Drive, which means Claude always works with the latest version. Giulia adds the handbook once, either to a chat with "Add from Google Drive" under the plus sign, or to a project through the "Drive" option in its Files section, and keeps editing in Google Docs. The project route is available only in private projects, not shared ones.